One cleanup step in Claude Enterprise deletes a skill for good, takes every version with it, applies to everyone, and immediately cuts off the people who had the skill turned on. There is no way to undo it. An Owner may take this step after tightening the Publishing setting and finding a skill that fails the new rule. The action is removing the skill from the organization library.